**Questions and answers: creative, competitors and waste in Adspirer**

These answers concern the Adspirer Ads & Performance Marketing Agent, a plugin on the Claude marketplace, and report what its listing says.

*Can the agent show what a rival brand is advertising?*
Yes. Under the heading of competitor ads research, the listing says Adspirer can pull any brand's live ads. The ads come from the public ad libraries. The purpose is to see which ad creative and which angles are running, where an angle is the approach an ad takes to its message.

*Does it work on the advertiser's own ads?*
The listing says it refreshes ad copy and creative. It also claims that the agent catches creative fatigue early, that is, the weakening response to an ad that its audience has seen many times.

*What does it do about audiences?*
It builds two kinds: custom audiences and lookalike audiences. A lookalike audience consists of people who resemble a group the advertiser already has.

*How would an advertiser learn that money is being wasted?*
Adspirer runs wasted-spend audits. An audit brings up the keywords, ad sets, placements and ASINs that are spending without converting. An ASIN is the identifier that Amazon gives a product.

*Do the audits notice abrupt changes?*
They do, according to the listing: sudden shifts in cost or in conversion rate are flagged.